Mateo's support team starts work from Slack through Claude Tag, and the sessions run on the company's own runners. He wants each log entry to point back to its Slack conversation, and his first draft stores only the thread's timestamp.

Claude Code self-hosted environments (public beta on Team and Enterprise plans) pass three variables to the wrapper script that the runner starts for each session. For a Claude Tag session belonging to one Slack thread, `CLAUDE_CODE_REMOTE_SLACK_THREAD_URL` is the link to the thread and `CLAUDE_CODE_REMOTE_SLACK_THREAD_TS` is its timestamp, such as `1700000000.000100`. `CLAUDE_CODE_REMOTE_SLACK_CHANNEL_ID`, such as `C0123ABCDE`, identifies the channel or direct message.

A Slack timestamp identifies a message only within one channel, so Mateo should record the channel ID alongside it. Any of the three can be unset, even in a Claude Tag session, and the timestamp can be present when the URL isn't. He checks each variable separately.